A firm generates board reports with Claude once a quarter, and its workspace sits idle in between. Someone disabled the firm's encryption key weeks ago, yet no warning came until the next report run failed.

Organization webhooks (beta, Claude API) depend on traffic for their customer-managed encryption key events. Anthropic sees a refusal from the key management service only when a request uses the key. With no such request, `external_key.failed` might not arrive.

Idle time affects the other event too. If no request uses the key within about a day of the last refusal, Anthropic stops waiting for a success, and `external_key.recovered` might not be sent. The firm can check for itself by validating the key with `POST /v1/organizations/external_keys/{external_key_id}/validate` and sending a Messages API request in each workspace that uses it.